**API request or settings button: two ways to end a Claude Enterprise member's sessions**

After a device is lost or stolen, a Claude Enterprise (claude.ai) organization can sign the member out everywhere by either of two routes.

| | Admin API (sign-out is in beta) | claude.ai organization settings |
| --- | --- | --- |
| What is used | `POST /v1/organizations/users/{user_id}/sign_out` | **Sign out everywhere** on the Members page |
| What it takes | An Enterprise Admin API key with `write:members` and `read:members`, best created before any incident | An owner; no key is needed |
| How the member is identified | The `id` returned by an email lookup | No API lookup; the action replaces it |

The settings action has one gap: an owner cannot apply it to their own account. An owner who loses a device signs out their own sessions from their account settings in claude.ai.

Neither route is the first move. The person is signed out of the identity provider, or their account there is disabled, before either one is used. Otherwise the device's holder still has a way back into Claude, through the identity provider session on the device or through the person's mailbox.

The routes also meet in the follow-up. Two conditions call for a second sign-out after 5 minutes: the audit log export or Activity Feed records a sign-in later than the first request, or the person was signing in to an app such as Claude Code. A team with a key sends the request again, and a team that cannot send it uses **Sign out everywhere** instead. Tell the member before the repeat, since it also closes whatever session they have opened in the meantime.